**What can an MCP server offer Claude besides tools?**

*Q: I'm new to this. I thought an MCP server was just a bundle of tools for Claude. Is that all it can hold?*

No, an MCP server can offer three kinds of things. Tools let Claude take actions and fetch data. Resources are data, such as a document. Prompts are saved messages. Picture a company server for booking meeting rooms: `find_available_rooms` and `book_room` are tools, each event's agenda can be a resource, and a team's regular booking request can be a prompt. Support depends on the app that connects. Claude Code and the Claude app handle all three, while an app that connects through the Claude API's MCP connector (beta) can currently use only tools.